**The `UserLocation` alias**

`UserLocation` is an old name that the Anthropic Python SDK keeps as an alias of its replacement, in `types/web_search_tool_20250305_param.py`:

```python
UserLocation = UserLocationParam
```

It illustrates a rule in the SDK's CLAUDE.md contributor guide: don't remove or rename an exported symbol, because users import it by name and their import would fail. When something is renamed, the old name stays as an alias of the new one.